**Q: So I've got the Salesforce Development plugin going in Claude Code, but I'm honestly not sure what to do next or whether another plugin would suit my task. Does it help with that?**

It does, through the `/discover` command, which has three uses. It can show ranked what's-next nudges across a six-stage journey, run on-demand feature detection on your Salesforce org, or find an uninstalled plugin that matches a specific task.

Installation has its own command in the Salesforce Development plugin, `/plugin-install`. That command confirms and installs exactly one uninstalled plugin-catalog entry, or it records an explicit decline.